**I keep the books for a few different businesses. With the QuickBooks plugin, do I need to start a new Claude chat every time I move from one to the next?**

No, a new chat isn't required. The Claude marketplace listing for the Intuit QuickBooks plugin, which handles QuickBooks Online bookkeeping in Claude, says you can "Switch between companies in one conversation." A bookkeeper could, for example, run a balance sheet for one company, switch to a second company, and reconcile an account there without leaving the conversation.